**Q: New to this. Is an MCP server just a bundle of functions the AI can call?**

Callable functions are only one of three features that a Model Context Protocol (MCP) server can offer to clients, the connectors inside an LLM application:

- **Resources** are context and data, for either the user or the AI model to use.
- **Prompts** are templated messages and workflows, meant for users.
- **Tools** are functions for the AI model to execute.

What you described is Tools. A server offers any of the three, so it need not provide them all. A handy way to tell them apart is the audience: Tools are for the model, Prompts are for users, and Resources can serve both.